**Questions and answers on Anthropic's "Claude can now connect to your world" announcement**

*What did Anthropic announce on May 1, 2025?*
It announced Integrations, a way to connect apps and tools to Claude. It also expanded Claude's Research capability with an advanced mode and made web search available globally for all Claude users on paid plans.

*What does a single Integration add in practice?*
Zapier is one illustration. It links thousands of apps by means of pre-built workflows. Through the Zapier Integration, Claude can reach those apps and a user's custom workflows in conversation. Anthropic's examples had Claude automatically pulling sales data from HubSpot and preparing meeting briefs based on the user's calendar.

*Can developers make their own Integrations?*
Yes. Anthropic said developers can create one in as little as 30 minutes. They can work from Anthropic's documentation or use solutions like Cloudflare that come with built-in OAuth authentication, transport handling and integrated deployment.

*How long does advanced Research take?*
According to Anthropic, reports arrive in anywhere from five to 45 minutes. Most finish within five to 15 minutes, and the 45-minute upper end applies to more complex investigations, which Anthropic said would typically take hours of manual research.

*How can a reader check a Research report?*
Claude supplies clear citations when it incorporates information from sources. The citations link directly to the original material, so the reader knows where each insight originated.